**Did a Claude Code compaction use the background summary?**

Before the context window is full, Claude Code's auto-compaction may already have built a summary in the background. Whether a compaction then made use of that summary is visible in telemetry, but not for every compaction. Manual compactions (`trigger` of `"manual"`) report it, and so do idle compactions in an interactive terminal session, where `trigger` is `"auto"`. For those cases, check the `precompute_reuse` attribute on the OpenTelemetry event `claude_code.compaction`.